`agent-memory-2026-07-22` is the `anthropic-beta` header value sent in the example requests for Retrieve a Memory, the beta endpoint that fetches one memory from a memory store. It is paired with the version `2026-10-21`. The same two headers appear in the examples for the Claude API, Claude Platform on AWS, and Google Cloud (Anthropic managed):

```bash
-H 'anthropic-version: 2026-10-21' \
-H 'anthropic-beta: agent-memory-2026-07-22'
```